**Q: Last time I added a second prompt version to an eval script, I ended up rewriting half of it. Will the Claude API skill's `runner-scaffold.mjs` put me through that again?**

It is designed to avoid that. The scaffold is already shaped for hillclimbing, meaning repeated rounds that compare new variants of your app against a baseline, so adding `v2` later takes one flag rather than a refactor.

Several pieces make that work. The command line accepts `--variant`, `--model`, `--reps` and `--timeout-s`. Filenames are rep-aware, so each repetition of a case gets its own trace, and runs can resume. The scaffold also handles frozen pairwise references and treats `_state.json` as read-only. Name variant directories exactly `baseline` or `v<N>`, because the report builder silently ignores names like `v1-better-prompt`.